Getting Medicaid policy from Georgia, New Jersey, Connecticut, Wisconsin, Kansas, Delaware or the District of Columbia requires driving a browser instead of running curl, says the REFERENCE-DATA.md file of the anthropics/healthcare fraud-detection skill. The prescribed method is `form_input` followed by a click in `claude-in-chrome`. It is needed because the doc IDs, which rotate, sit behind a dropdown or `__doPostBack`. The file's name for this architecture is the ASP.NET/DNN postback portal.